**We moved Claude Code to group-based configurations, and I want our data team back on the settings they had under the old org-wide policy. I just hit "Restore this version" on the org-wide page, right?**

No. On the organization-wide page, **Restore this version** changes the organization-wide configuration itself, and your data team's group configuration is a separate one. What you want is a copy. Open the organization-wide configuration at `https://claude.ai/admin-settings/claude-code/managed-settings/org-wide`, and if the settings you're after are in an older version, select it from that page's version menu. Copy those settings into the data team's group configuration. Group configurations are part of Claude Code server-managed settings on Enterprise plans, and they don't merge with the organization-wide configuration, so each one must hold every setting that its group should have.